**"Access that a removal leaves" in the Claude Tag API**

Access that a removal leaves is whatever Claude can still reach after a repository is taken off a Bundle's list, or after the list is cleared. The Claude Tag API (beta, Claude Enterprise organizations only) has four cases:

* Read-only access that a person also granted in claude.ai
* Write access from another Bundle that the session has
* Content that a running session already copied from the repository
* Access that the Bundle's lists leave out

The removal does reach sessions that are already running, though with a delay.